A nurse manager hears that her hospital has added an AI app to Slack. Her unit coordinates in a private channel, and she asks the administrator whether the app can see it.

The app is Claude Tag, the Claude app that works in Slack channels, and it reads Slack with the same visibility a workspace member has. Claude reads and posts in the channels it has been added to. It can read a private channel only after someone in that channel invites it, and it never searches private channels. Her unit's channel is therefore unreadable to Claude until one of its members sends an invitation.

Public channels are different: by default Claude can search all of them by keyword, even ones it hasn't joined. Because Anthropic's Business Associate Agreement doesn't cover Claude Tag, protected health information must stay out of any private channel Claude is invited to.